To reach an APPROVE or PEND recommendation on a prior authorization request, several steps come first: gathering the member, service, provider, and clinical documentation; pulling structured clinical data out of the documents; matching that evidence to coverage policy criteria; and assessing medical necessity. In Anthropic's Claude for Healthcare plugin, those steps are the job of Intake & Assessment, which is Subskill 1 of the Prior Authorization Review Skill. A payer professional reviews the result.